**Ending a loop that won't quit**

Every so often, a bot that reconciles a school's timetable conflicts keeps moving the same classes around, request after request, and never reports back.

Calls are the thing to count in this Claude API agent loop, and there are two tools for it. The stop is a cap on calls per task, which the application's own code enforces and the model cannot see. The signal is a last-call message, text shown to the model saying that its next call is its last.

The developer counts calls in the loop code, sets the cap above what healthy tasks need, and sends the last-call message on the turn before the cap, so that Claude answers instead of being cut off. One check comes first: some Claude models read harness text inside or straight after a tool result as a possible prompt injection.